**Do preserved-thinking fixes need a quality check, or is keeping the reasoning valid automatically an improvement?**

Some need one. When you have a quality eval and the fix is one of the behavior-affecting kinds, rerun the eval after applying it. This holds for Claude API harnesses on any preserved-thinking model, Claude Haiku 5.5 and Claude Fable 5.2 included.

A fix can clear its attribution line, the line in the `prefix_diff.py` output that names the history edit it targeted, and still move the eval. In that case you record the result and revert the fix. The one exception is a change made for safety, which is recorded and stays. Judge the movement across the whole slice of replayed conversations.